**Q: How does the API decide effort and thinking for the fallback model when my request's values might not suit it? Can I see what it chose?**

Under the `server-side-fallback-2026-07-01` beta of server-side fallback on the Claude API, four settings follow one precedence order for each attempt: `output_config.effort`, `output_config.task_budget`, `thinking` and `speed`.

1. A value on the `fallbacks` entry wins.
2. Otherwise the request's value is used, provided the fallback model supports it.
3. Otherwise the fallback model's default applies, and no error is raised.

Visibility is limited. Apart from `usage.speed`, the response doesn't tell you what an attempt resolved to. When a specific effort or thinking configuration matters, set it on the entry so that step 1 decides it.